GDPR, CCPA, SOC 2 Type II and ISO 27701 are the four compliance items named on the Claude marketplace page of one sales intelligence plugin. According to that page, the platform behind the plugin is backed by compliance with all four. The platform is Lusha, a B2B database whose plugin brings verified contact data and company data into a Claude chat.